# Decision guide: archive Compliance API data or fetch it on demand?

An integration with the Claude Compliance API can either export data to its own archive or retrieve it from the API when needed. Direct retrieval is the default. An archive is warranted when data has to outlast retention or deletion. The content endpoints (chats, files, projects and session transcripts) serve Claude Enterprise data only.

**Does a legal-hold or audit horizon exceed 6 years?** Anthropic retains Activity Feed records for 6 years. For longer horizons on activity metadata or local session transcripts, export both as you ingest them.

**Is the content-retention policy shorter than the eDiscovery horizon?** Chat, file and project content follows the organization's claude.ai retention policy, and a user can delete it earlier. Export chat and file content before the window closes, since the API can't return what retention has removed.

**Has the organization set a finite custom conversation retention period?** Local session transcripts, from sessions on users' machines, last 6 years by default and 30 days where HIPAA readiness is enabled. A finite custom period applies to them even when it is under 6 years. Export each transcript that must outlive the period before it expires; extending the period afterward brings nothing back.

**Could a workflow call a `DELETE` endpoint?** A Compliance API hard-delete, such as one enforcing data loss prevention rules, is permanent and has no recovery window. Retrieve and archive the target first.

**Must content outlast deletion?** Archive at ingestion any chat content or remote (cloud) session transcripts that have to be kept after deletion, and any Claude Tag transcripts that must be retained.

When none of these applies, query the API directly and keep no parallel copy.